Oksana, an accountant, opens Claude Desktop on Monday morning and finds it asking her to sign in, with no inference provider configured. It worked on Friday. The help desk tells her that the company's settings service is down.

Her company uses a bootstrap server, an HTTPS endpoint that returns each user's configuration at launch. If the user has not yet signed in, or the fetch fails with no cached response from the current session, Claude Desktop starts in a degraded state with no inference provider configured and prompts the user to sign in. The cache is held in memory, so Friday's response doesn't count toward Monday's new session. There is one exception: a device that can use its own inference connection avoids the degraded start. A new employee who hasn't signed in yet sees the same prompt.